After getting her Linux bot to join a session, a research assistant at an agricultural lab has two questions: how to keep the program alive while the session runs, and in what order to shut things down afterward. The complete bot example in the Video SDK for Linux architecture guide of the partner-built Zoom plugin (anthropics/knowledge-work-plugins) answers both at the end of `main`. It stays in a loop that sleeps 100 milliseconds per iteration while a `running` flag is true. Once the loop ends, it leaves the session, cleans up the SDK, and destroys the SDK object, in that order.

```cpp
// Keep running
while (running) {
    std::this_thread::sleep_for(std::chrono::milliseconds(100));
}

// Cleanup
sdk->leaveSession(false);
sdk->cleanup();
DestroyZoomVideoSDKObj();
```

Here `sdk` is the object returned earlier by `CreateZoomVideoSDKObj()`.